Handling what can still run is the step just before deleting a compromised MCP tunnel's credentials in Claude Enterprise. The action depends on the deployment tool:

* **Docker Compose:** Remove the daily renewal, unless you reuse the directory.
* **Argo CD:** Delete the Application if you won't reuse it, because automated sync brings the Deployment back.
* **`kubectl apply`:** Delete from the cluster the resources in the install's manifests.